**The `voyageai` Python package: installation and minimum version**

`voyageai` is the official Python package for creating embeddings, which are numerical representations of text, with Voyage AI models such as `voyage-4`. Install it with pip:

```bash
pip install -U voyageai
```

One version condition applies. A model API key from MongoDB Atlas, the credential created under **AI Model APIs** in an Atlas project, requires version 0.3.7 or later of the package. After installation, you import `voyageai`, create a client object, and start embedding texts.